**Q: My understanding is that the DataRobot Agent Skills plugin for Claude bundles several separately named skills. Is that right, and what are they called?**

That's right. Under "What's included", the Claude marketplace listing for DataRobot Agent Skills shows these six skills:

- `datarobot-agent-assist`
- `datarobot-agent-assist-build`
- `datarobot-agent-assist-simulate`
- `datarobot-agent-llm-selection`
- `datarobot-app-framework-cicd`
- `datarobot-data-preparation`

The first four concern AI agents on DataRobot: designing and building them, testing them before deployment, and configuring their LLM integration. Of the remaining two, `datarobot-app-framework-cicd` deals with CI/CD pipelines for DataRobot application templates, and `datarobot-data-preparation` deals with getting data ready for DataRobot projects.